A repository administrator is asked to give an automated fixer access to the team's code. He wants to grant what it needs and be sure nothing reaches the main line unreviewed.

The sentry-autofix quickstart in anthropics/claude-quickstarts, where Claude Managed Agents sessions fix Sentry errors, sets two GitHub requirements. First, the repository's default branch must have a ruleset that requires a pull request. The agent's sandbox can push, so the server checks at startup for an active ruleset on the base branch and exits if there is none. A classic branch protection rule is not accepted, since it exempts repository admins by default. Second, he creates a fine-grained token for that one repository, with Contents and Pull requests set to read and write and the Workflows permission left off. The token goes in `.env` as `GITHUB_TOKEN`.